Ingrid leads a small engineering team, and one of her developers has asked to add a plugin with architecture notes on FastAPI, authentication and rate limiting. Before she agrees, Ingrid asks a simple question: does anyone know who made it?

The plugin is Pyvar Arch API Gateway, and its page in the Claude plugin marketplace on claude.com has a field that speaks to this. The field is called "Developer tier", and for Pyvar Arch API Gateway it shows Verified. The page explains the label in one sentence: "Verified plugins come from developers whose identity Anthropic has verified." The statement concerns the developer's identity, and Anthropic is the party that did the verifying. Ingrid can find the tier on the listing just above the plugin's categories (Engineering, APIs and Code), where a "Learn more" link accompanies the explanation.